**Smallest footprint when storage is unavoidable**

Storage needs vary across Anthropic's APIs and features. When a Claude API feature has to hold data in order to operate, Anthropic limits what it retains to what is technically necessary and aims the design at the smallest possible retention footprint. When a feature has no need to hold customer prompts or responses, a different outcome opens up: that feature might be eligible for zero data retention, known as ZDR.